# Questions about an agent's conversation after compaction

Server-side compaction is a beta feature of the Claude API, turned on with the header `compact-2026-09-04`. An agent asks Claude to summarize its conversation, and the API returns the summary in a compaction block. These questions cover what happens once a usable summary has arrived.

**What should the conversation history contain now?**
Exactly two messages: an assistant message holding the compaction block, followed by the next user message. In Python, where `summary` is the response to the summary request and `history` is the agent's message list:

```python
history = [
    {"role": "assistant", "content": summary.content},
    {"role": "user", "content": "Keep going with the task."},
]
```

Everything that was in `history` before is replaced, and the block goes in unchanged.

**Does Claude still know what the old messages said?**
Only as far as the summary records it. After the swap, Claude's knowledge of those messages is whatever the summary says about them.

**Can Claude recover a detail that the summary left out?**
No. Claude can't get an omitted detail back. If the agent still needs something from the old messages, it has to resend it.

**What about a PDF or image sent earlier in the task?**
It doesn't carry over, because the summary is plain text. An agent that needs Claude to read a chart in an earlier PDF sends that PDF again.

**Is the beta header finished with after the swap?**
No. Later requests include the compaction block in their messages, so they all need `compact-2026-09-04` as well.